During code review of a library's book-recommendation service, someone points out that the `try` block wraps only the call to Claude. The lines that read the answer sit outside it. Could those lines throw?

With the Anthropic C# SDK's defaults, they can. In rare cases the Claude API might return a response that doesn't match the expected type. The SDK raises nothing when that response arrives. It throws `AnthropicInvalidDataException` only when code directly accesses the mismatched property, so property reads belong inside the guarded block (`parameters` is a `MessageCreateParams`):

```csharp
try
{
    var message = await client.Messages.Create(parameters);
    foreach (var block in message.Content)
    {
        if (block.TryPickText(out var textBlock))
        {
            Console.WriteLine(textBlock.Text);
        }
    }
}
catch (AnthropicInvalidDataException)
{
    Console.WriteLine("Unexpected response data.");
}
```

Calling `message.Validate()` is the way to check the whole response upfront.